WIF, short for Workload Identity Federation, gives an AWS workload access to the Claude API in exchange for an OpenID Connect (OIDC) identity token signed by AWS. Two paths supply that token. The recommended path is a call to `GetWebIdentityToken`, an API of AWS STS (Security Token Service). The alternative is the Kubernetes projected-token path, which is available only to EKS workloads.